**`hasTrustDialogAccepted` in `~/.claude.json`**

`hasTrustDialogAccepted` is a per-project value in Claude Code's `~/.claude.json` file. Setting it to `true` skips the folder trust prompt that demo mode (`IS_DEMO`) and background sessions began showing in Claude Code 2.1.341, released December 9, 2026. The value sits at this location, where `<path>` is the folder's path:

```
projects["<path>"].hasTrustDialogAccepted
```

On Windows, write the path with `/` as the separator.